**Why per-request context should not lead the system block**

If each Claude API request opens its system prompt with content unique to that request, no two requests share those opening bytes, and every one incurs its own cache write. The following Python layout has that flaw, because `intake_packet(cid)` (per-claim text) precedes `MANUAL` (a fixed manual):

```python
system=[{"type": "text", "text": intake_packet(cid) + "\n\n" + MANUAL, "cache_control": {"type": "ephemeral"}}]
```

Splitting it into two blocks repairs the sharing:

```python
system=[{"type": "text", "text": MANUAL, "cache_control": {"type": "ephemeral"}}, {"type": "text", "text": intake_packet(cid)}]
```

This arrangement, with the breakpoint after the fixed block and the changing text left uncached at the end, is the stable-first layout.